Fast mode, which gives faster answers from some Claude models at a higher price per token, is offered in Code sessions of Claude Desktop on third-party (3P) 20.10192.0 or later for models marked with `supportsFastMode`. It stays off in two setups. Sessions that start through a corporate launcher don't let users enable it. Neither do devices that a Claude apps gateway configures, since that gateway supplies the model list and has no way to mark models in it.